**`--remote-control` and `--rc` in Claude Code**

`--remote-control`, abbreviated `--rc`, starts an interactive Claude Code session with Remote Control enabled. Remote Control lets you also control the session from claude.ai or from the Claude app. The flag optionally takes a name for the session:

```bash
claude --remote-control "My Project"
```

Here the session is called `My Project`. Since the name is optional, the flag can also be passed with nothing after it.